**I'm hoping to do geographic analysis without leaving my chat with Claude. If I connect CARTO, is it true that Claude can show me a map I can interact with right there in the conversation?**

Yes. Displaying interactive maps directly in the conversation is one of four abilities that CARTO's Claude marketplace listing gives Claude through the CARTO MCP Server. The other three are running spatial analyses, creating and editing maps, and building and running analytical workflows. That means Claude can do the analysis as well as present it: it can make a new map or edit an existing one, assemble an analytical workflow and execute it, and show an interactive map in the same chat. CARTO is a platform for spatial analysis, visualization and geospatial application development for enterprise teams.